A small accounting software company is adding a Claude-based helper that can issue refunds. The product manager insists that a staff member click "approve" before any refund goes out, and the operations team wants its own log format for every action. The developer had planned to let the SDK execute every function automatically.

That automatic option is the tool runner, a beta helper in the Claude SDKs that runs tools as soon as Claude calls them and manages the conversation for the developer. It is not the recommended fit here. When an application needs human-in-the-loop approval, custom logging or conditional execution, the manual tool-use loop is the one to use. In the manual loop, the developer's own code handles tool calls, tool results and conversation management, so the refund step can wait for the approval click and write the team's log entry.